**Isn't Claude Code basically a chatbot where I paste my code into a browser tab?**

That describes web-based chatbots, and Anthropic's article on agentic coding draws the contrast explicitly. Those chatbots analyze the code snippets you paste into a browser. Claude Code instead operates directly in your terminal or IDE (your integrated development environment), with full access to read and modify your codebase. The same article calls Claude Code "the most comprehensive solution for developers" who are ready to adopt agentic coding, meaning AI agents that carry out whole tasks rather than suggesting snippets. That ranking is Anthropic's own description of its product.